**Besides Claude Code, what should I have on my machine before using the Code Modernization plugin?**

Four things help, all optional, and `preflight` checks them. `scc` or `cloc` supplies size metrics. Python 3.8 or newer, available as `python3` (on Windows, `python` or `py -3` works), is used for the map, the shard builder, the proof and the report. Having the whole system in the tree, including deployment descriptors, copybooks and DDL, is what entry points and data lineage need. A build toolchain for your stack enables the strongest proof, which runs old and new code side by side. Without a toolchain, the Code Modernization plugin falls back to recorded-output tests and says so.